**New to this demo. How is the UI supposed to find out which listeners are currently active?**

It gets them over the WebSocket. In the email-agent demo (anthropics/claude-agent-sdk-demos, TypeScript), listeners are scripts that watch for events like incoming mail, and the listeners design broadcasts the active ones in a `listeners_update` message:

```typescript
{
  type: "listeners_update",
  listeners: ListenerConfig[]
}
```

The `listeners` field holds an array of `ListenerConfig` objects. Each has an `id`, a human-readable `name`, an optional `description`, an `enabled` boolean and the `event` it listens for, such as `email_received`. That is the same array type that the demo's `ListenersPanel` component takes as its `listeners` prop.